A documentary team uses an agent to sort transcripts and build a shot index. Editors step away mid-task and return later, so their developer wrote code that saves the chat log, archives the working folder and reloads both on every restart.

Claude Managed Agents (beta) is stateful by design, so it handles that bookkeeping. A session is a running agent instance performing a specific task within an environment. Sessions are long-running and resume cleanly after pauses. Three things are stored server-side: conversation history, sandbox state and outputs. When an editor comes back, the app sends another user event to the same session, and it can fetch the full event history that the service keeps. This server-side storage is also why Managed Agents is not currently eligible for HIPAA BAA coverage or, outside self-hosted Managed Agents, Zero Data Retention.